**Checking how an in-house extension has been shared**

Priya runs internal tooling at a logistics firm. Her team published an add-on for the organization, and she has been tracking its sharing in a spreadsheet that is always out of date. She wants a script that asks Anthropic directly.

The add-on is an organization plugin, and the Anthropic Python SDK lists its shares with `client.organization.plugins.shares.list(plugin_id, **params)`. The plugin's ID is the first argument, and `**params` stands for further request parameters passed as keywords.

```python
# client is the Anthropic Python SDK client
shares = client.organization.plugins.shares.list(plugin_id)
```

This call sends GET /v1/organizations/plugins/{plugin_id}/shares. It returns `SyncPageCursor[PluginShare]`, a paginated result whose items are `PluginShare` objects. Because the path contains one plugin ID, Priya calls the method once for each plugin she wants to check.